**Reference Sheet: Company, Identifier and Financial Tools in S&P - Deterministic Retrieval**

The Claude marketplace plugin S&P - Deterministic Retrieval lists 22 tools for reaching S&P Global data. Every tool name starts with `get_`, and most finish with `_from_identifiers`. Two short names that break the second pattern are `get_latest` and `get_n_quarters_ago`. This sheet covers three groups within the 22.

**Company information.** Six tools have names that concern a company itself or its links to other companies:

- `get_info_from_identifiers`
- `get_company_other_names_from_identifiers`
- `get_company_summary_from_identifiers`
- `get_company_description_from_identifiers`
- `get_competitors_from_identifiers`
- `get_business_relationship_from_identifiers`

The summary tool and the description tool are separate entries in the list.

**Security identifiers.** The plugin has two tools in this group, one named for CUSIP and one for ISIN:

- `get_cusip_from_identifiers`
- `get_isin_from_identifiers`

**Financial and market data.** Five tools carry names referring to statements, line items, segments, prices and capitalization:

- `get_financial_statement_from_identifiers`
- `get_financial_line_item_from_identifiers`
- `get_segments_from_identifiers`
- `get_prices_from_identifiers`
- `get_capitalization_from_identifiers`

These three groups account for 13 tools, and all 13 names end in `_from_identifiers`. Adding `get_latest` and `get_n_quarters_ago` brings the count to 15. The other seven tools in S&P - Deterministic Retrieval are named for earnings, transcripts, mergers and transaction advisors.